**An overnight job versus a live chat**

A nightly run that classifies the day's records has no person watching for results, while a chat interface does. That difference decides which of the two can move to the cheaper asynchronous route on the Claude API, the Batch API: the nightly run qualifies and the chat does not. If the nightly job normally calls tools in a loop, its inputs can be fetched in advance to collapse it into a single request, unless doing so alters the model's reasoning, in which case batching is skipped.